**Q: We sell on Shopify, take payment through Stripe and keep our books in QuickBooks. I suspect adding up revenue from all three would overstate it. Am I right?**

A: Yes. The gotchas file for the report-builder skill in Anthropic's Small Business plugin points out that a Shopify order settled through Stripe and recorded in QuickBooks exists in three systems. Summing across connected tools inflates revenue, sometimes by double. In the file's bad example, summing all three shows USD 129,000 when actual revenue was USD 43,000. The fix is to pick one system for revenue and say which one in the report:

```
Revenue — USD 43,000 (source: QuickBooks; Shopify and Stripe used for
          fulfillment and fee detail only)
```